`api/itinerary.py` in the ACME Travel example of anthropics/commerce-agents registers `present_itinerary`, the tool behind the storefront's day-by-day trip layout. Each day of the itinerary is filled from products that the session has already seen. The night structure of the trip is recorded through `note_trip_plan`.